Detection and review can be split between two parties. Automated safety monitoring operated by Anthropic flags cases, and staff at the customer's organization then look at them, with no reviewer at Anthropic taking that role. The flagged items are called Safety Cases. The arrangement that divides the work this way, by keeping Anthropic Human Review always off, is Enterprise Frontier Safeguards (EFS), currently in beta for eligible organizations using Claude's most capable models.